A no-code automation step calls Claude Sonnet 5.5 for a choir's rehearsal planner. The tool exposes only the status code and error text of a failed call, and the builder needs to know which earlier message was altered.

Response headers are not required. Send the beta header `thinking-binding-controls-2026-08-01` with:

```json
"thinking": {"type": "adaptive", "block_binding": {"prefix_mismatch_behavior": "error"}}
```

When a replayed `thinking` block no longer matches the conversation that produced it (the preserved-thinking check), the Messages API returns a 400 whose text carries the diagnosis. It usually ends by naming the first changed path:

```text
Content that preceded this block when it was created is missing from this request, starting at `messages.2`.
```

Here, inspect `messages.2` in the sent body. That last sentence differs with the kind of edit and is sometimes absent, so store the full text rather than matching one wording.